A message thread shortens the request, not the context that Claude sees. In this Claude Messages API beta (header `message-threads-2026-08-12`), later turns upload only new messages and the previous response `id`, and the API rebuilds the complete conversation on the server before it calls the model. The response format does not change either: a threaded request returns the usual Messages API message.